A denied connector call, a user stopping Claude mid-run, text edited before it went out, and a session on a self-hosted runner pool can each leave a file reference with no accompanying text. File uploads and attachments always lack one, although their references look alike. So in remote session transcripts from the Compliance API (Claude Enterprise only), a `sha256:<hash>:<path>` value in a tool input may have no matching `[Text from file sha256:<hash>:<path>]` entry in the result.